Energy simulations in an architecture firm's design assistant take a long time. Claude often asks for a quick materials lookup and a full building simulation in one turn, and the developer holds back the lookup's answer until the simulation ends, because results for a turn must go back together.

Async tools, an optional Claude API feature for slow custom tools, fit this case. The rule of parallel tool use stays in place: the next user message holds one `tool_result` for every `tool_use` block, matched by `tool_use_id`. What changes is that the slow call's `tool_result` block can have `status: "running"` in that message. The materials lookup gets its ordinary result alongside it, with both blocks placed before any text content.

The developer then sends the simulation's actual output in later messages.